**Must I build my own tool router?**

*Senior backend dev here. We expose about 3,000 operations. I was going to write a pre-filter that picks which tool definitions Claude gets per request. Does the Claude API have something for this already?*

Yes, the tool search tool (`tool_search`). It lets Claude work with thousands of tools by discovering them and loading them on demand, which is the job your pre-filter was meant to do.

Tool search is a server tool, so it runs on Anthropic's infrastructure and needs no handler code in your application. The operations in your catalog are a separate matter: for tools you define, you write the schema, and your application runs each call and returns the `tool_result`.